**Q: Should I prepend something like "From page X, section Y:" to every passage I retrieve, so that Claude knows its origin? First time using the Go SDK for RAG.**

The search result block has dedicated fields for that information. A search result block is the Claude API content block that carries text you retrieved yourself. In the Anthropic Go SDK it is `anthropic.SearchResultBlockParam`, and two string fields label the passage. `Source` says where the text came from, for example `"https://docs.example.com/auth"`. `Title` names it, for example `"Authentication"`. The passage itself goes in `Content`.

```go
&anthropic.SearchResultBlockParam{
    Source:    "https://docs.example.com/auth",
    Title:     "Authentication",
    Content:   []anthropic.TextBlockParam{{Text: "Send the API key in the Authorization header."}},
    Citations: anthropic.CitationsConfigParam{Enabled: anthropic.Bool(true)},
}
```

Every search result block carries its own `Source` and `Title`, so fill them from the record that the passage came from.